If Claude never seems to see the images you just attached, and a `was removed` line appears turn after turn in a long, image-heavy Claude Code conversation, the newest images may be getting discarded while the oversized one stays. Claude Code could remove the last-attached images rather than the one exceeding the limit in releases before v2.1.299, so update if you are on one of those.